**Scheduled jobs ask again right after a restart**

Dmitri supports laptops at a research lab. Users report that when they relaunch Claude Desktop on 3P (third-party), a scheduled task sometimes asks for a tool approval they granted days earlier, well within the approval period the lab configured.

The cause is how the lab delivers its settings. The period comes from `mcpScheduledTaskApprovalLifetimeDays`, the number of days a scheduled task reuses a persistent MCP tool approval. A managed key can be set in an MDM profile, in the local configuration file, or returned from a bootstrap server, which the app fetches configuration from. When a bootstrap server sets this particular key, scheduled tasks ask again after each app start until the app has fetched the configuration.

Dmitri can tell users that these prompts are expected between launch and that fetch.